A URI is the address of an MCP resource, and no resource can go without one. `agenda://spring-workshop` is an example, identifying a workshop agenda that an MCP server offers for people to attach to messages. The author of the MCP server chooses the URI. It has no obligation to mirror any name or path in the system where the data is stored, such as a company's booking system.